Handing tasks to teammates, running many-piece jobs such as hundreds of document reviews, and consulting an advisor mid-turn are three different jobs in Claude Managed Agents (beta), and each is configured in its own place. Teammates go in the roster under `subagents`, and dynamic workflow runs are governed by `workflows`. The advisor does not belong in the list of teammates at all: it goes in `advisor`, as `{"type": "enabled", "model": ...}`. All three are members of a `multiagent` block whose type is `multiagent_20261001`. That type is not accepted on Amazon Bedrock, where advisor models are also unavailable.